**`ZOOM_UI_TOOLKIT_BASE_URL`**

`ZOOM_UI_TOOLKIT_BASE_URL` is an optional `.env` key for the Zoom UI Toolkit (Video SDK), as described in the UI Toolkit reference of the partner-built Zoom plugin in Anthropic's knowledge-work-plugins repository. It holds the app base URL used by the developer's token service. The developer sets it to the origin of the deployed app. Among the three standard keys in that reference it is the only optional one, since `ZOOM_VIDEO_SDK_KEY` and `ZOOM_VIDEO_SDK_SECRET` are both required.

```
ZOOM_UI_TOOLKIT_BASE_URL
```